**Q: What do measurements say about a frontier Claude model farming work out to cheaper worker models?**

That is the orchestrator pattern: the frontier model plans and delegates bulk work. It buys something only when there are many independent pieces to hand off, ideally too many for one context window. Anthropic's results were mixed:

- On work larger than any context window, it cost about half as much as the frontier model working alone, but it scored lower.
- On routine search work, it acted as tail insurance, meaning protection against the most expensive tasks. Average cost was about half, and less still at the expensive tail.
- On the harder full search set, that advantage reversed.

Treat it as an architecture change and validate it on your own Claude API workload.